**Undoing a revoked permission on Claude's Microsoft 365 connector**

Getting one revoked permission back returns all of them. If an admin removed several Microsoft Graph permissions from the Microsoft 365 connector for Claude and now wants only one restored, the restore grants the full set the connector requests, including the write permissions. The admin then has to revoke the unwanted ones a second time. The restore itself is a repeat of the admin consent step from manual setup in Microsoft Entra ID, done by visiting each app's `adminconsent` URL in a browser:

```
https://login.microsoftonline.com/{your-tenant-id}/adminconsent?client_id=<appId>
```